A product designer's desk display kept showing stale session information after she carried her laptop to another floor. She wants the display to notice when the link to the Claude app is gone. The Hardware Buddy BLE Protocol, spoken by the Claude desktop apps over Bluetooth LE, gives her a timing rule. The apps send a heartbeat snapshot, a JSON object that describes the current sessions, whenever something changes, and they also send a keepalive every 10 seconds. A healthy link therefore carries traffic even when nothing is happening. A device that receives no snapshot for about 30 seconds should treat the connection as dead. Her firmware can record when the last snapshot arrived and stop showing old data once roughly 30 seconds have passed.